**Q: We run BigQuery, dbt, Looker and Fivetran. Which parts of a stack like ours can Anthropic's Data Analyst plugin connect to, and where is that configured?**

The README of the Data Analyst plugin (anthropics/knowledge-work-plugins) names all four. It says the plugin works best when connected to your data infrastructure through MCP servers, which you configure in `.mcp.json` or Claude Code settings to enable direct data access. It suggests adding servers for:

- **Data warehouse:** Snowflake, Databricks, BigQuery, Definite or any SQL-compatible database
- **Analytics/BI:** Amplitude, Looker, Tableau or similar
- **Notebooks:** Jupyter, Hex or similar
- **Spreadsheets:** Google Sheets, Excel
- **Orchestration:** Airflow, dbt, Dagster, Prefect
- **Ingestion:** Fivetran, Airbyte, Stitch

To check which tools are connected, the README points to the plugin's `CONNECTORS.md` file.